If events in a macOS app using the Zoom Meeting SDK seem to behave at random, the listeners are the thing to inspect. One possibility is that a listener was attached more than once; the other is that it was detached sooner than it should have been. The Zoom plugin for Claude records this as "Random event behavior -> listeners attached multiple times or detached too early" in its Meeting SDK macOS 5-Minute Preflight Runbook.